**`--permission-mode auto` in a wrapper script**

`--permission-mode auto` starts Claude Code sessions in auto mode. In self-hosted environments (public beta, Team and Enterprise plans), pin it from the `command` hook or the wrapper script, the executable the runner starts in place of Claude Code:

```bash
#!/bin/bash
exec "$CLAUDE_RUNNER_CLAUDE_BIN" "$@" --permission-mode auto
```

It follows `"$@"` because the last `--permission-mode` wins. The pin holds until a client sets a mode. Use it only where session containers have default-deny network egress and the remaining deployment hardening. Routine tool calls, `Bash` network requests included, run with no human in the loop in auto mode and on the default pre-approved tool set.